# Version Thresholds That Change `ant` Authentication

Some authentication behavior of Anthropic's `ant` CLI and the Claude API SDKs depends on the installed version.

| Component | Threshold | What depends on it |
|---|---|---|
| `ant` | 1.42.0 | Claude Platform on AWS support (`ant apply` needs newer) |
| `ant` | 2.9.0 | Logout revokes tokens as well as deleting them |
| PHP SDK on Windows | 1.11.0 | Earlier versions read a different folder from `ant` |

**`ant` 1.42.0.** From here, `AWS_REGION` with `ANTHROPIC_AWS_WORKSPACE_ID`, or `--aws-region` with `--aws-workspace-id`, sends commands to the AWS gateway. `AWS_REGION` by itself never selects AWS; the workspace ID, `--aws-region` or an AWS API key does. `ant beta:worker` ignores these settings.

**`ant` 2.9.0.** `ant auth logout` removes the active profile's tokens, and `--all` removes every profile. Revocation adds a network step aimed at the profile's saved `base_url`, with `ANTHROPIC_BASE_URL` as the fallback. A proxy or gateway named in that variable would get the tokens, so log out without it:

```sh
env -u ANTHROPIC_BASE_URL ant auth logout
```

```powershell
$env:ANTHROPIC_BASE_URL = $null; ant auth logout
```

The PowerShell form exists because that shell lacks `env`. Run it in a new window, since the variable stays cleared there.

**PHP SDK 1.11.0.** On Windows, an older PHP SDK may miss a login saved by `ant auth login` or find a stale one. A related mismatch on Linux and macOS comes from the environment: with `XDG_CONFIG_HOME` set, `ant` uses `$XDG_CONFIG_HOME/anthropic`, whereas the Python, Java, Ruby and PHP SDKs read `~/.config/anthropic/`. In both cases, set `ANTHROPIC_CONFIG_DIR` to the `Config dir` from `ant auth status`.